**Code review: a cleanup script that calls Remove Federation Rule Workspace**

The script below is meant to disable a workload identity federation rule for a workspace through the Claude API. Its author stored an Admin API key in `ADMIN_KEY`.

```bash
# TODO: avoid running twice, a second delete might fail
curl https://api.anthropic.com/v1/organizations/federation_rules/$FEDERATION_RULE_ID/workspaces/$WORKSPACE_ID \
    -X DELETE \
    -H 'anthropic-version: 2026-10-21' \
    -H "Authorization: Bearer $ADMIN_KEY"
```

**Blocking: wrong credential.** The URL, the method and the version header are all fine, but this endpoint does not accept Admin API keys. The Bearer value has to be an OAuth access token with the `org:admin` scope.

**Remove the TODO.** The worry behind it is unfounded. Removal is idempotent, so a DELETE for an enablement (the rule being turned on for that workspace) that is already gone still succeeds. No guard against a second run is needed.

**Surface failures.** Nothing in the script tells its operator what to look for when the call fails. The endpoint can answer with HTTP status 403 and the code `sandbox_egress_restricted`, which appears as the value of `error.details.error_code` in the response body. The general HTTP errors that any Claude API method can return are possible as well. Please log the status and that field.

The corrected call follows, where `ANTHROPIC_API_KEY` holds the `org:admin` OAuth token and not a key:

```bash
curl https://api.anthropic.com/v1/organizations/federation_rules/$FEDERATION_RULE_ID/workspaces/$WORKSPACE_ID \
    -X DELETE \
    -H 'anthropic-version: 2026-10-21' \
    -H "Authorization: Bearer $ANTHROPIC_API_KEY"
```

One caveat for whoever reuses the script: with an OAuth token it manages rules whose `oauth_scope` is `workspace:developer` or `workspace:inference`, and other scopes may need a Console session.